**The row-level `user_id` field in Get Project Usage**

`user_id`, at the top level of a row from the Claude API's beta Get Project Usage endpoint (`GET /v1/organizations/analytics/projects`), is a tagged user identifier such as `user_...`. It is present only when the request grouped by `user_id`, as in this call:

```bash
curl -g "https://api.anthropic.com/v1/organizations/analytics/projects?group_by[]=user_id" \
    -H 'anthropic-version: 2026-10-21' \
    -H "Authorization: Bearer $ANTHROPIC_API_KEY"
```

It is a different field from `created_by.user_id`, which identifies the project's creator. The endpoint is for Claude Enterprise organizations, and the key must carry the `read:analytics` scope.